Generating ideas and directing the systems that carry them out is where a founder's attention goes in an AI-native startup, according to Anthropic. Those systems include AI agents, tools and whatever small team the company has. The work that used to fill most of a founder's time was execution, such as coding, people management and daily operations. Anthropic sums up the shift in "The founder's playbook: Building an AI-native startup" by saying the founder becomes far more an orchestrator of agents than an individual contributor.